# How to authenticate a CLI with a Claude Managed Agents vault

Vaults store credentials for Claude Managed Agents. With environment variables in vaults, a feature announced in public beta, a command-line tool (CLI) inside an agent's sandbox can call an authenticated API without the agent holding the key.

1. **Check how the CLI sends its key.** Most CLIs that put their key in an HTTP request work with vault environment variables. Anthropic names the Browserbase, KERNEL, Notion, Ramp and Sentry CLIs among them. Browserbase and KERNEL brought browser capabilities to Managed Agents for the first time, so an agent can navigate and interact with the web alongside its other tools.
2. **Register the key.** Add the API key to the vault together with an environment variable name and the domains the key is allowed to reach.
3. **Let the CLI use it.** CLIs installed in the agent's sandbox can now make authenticated API calls. The sandbox contains only a placeholder, so the agent never sees the real key. The real value is attached at the network boundary, and only on requests going to the domains you allowed.
4. **Change the key when needed.** Update it in the vault. Sessions that are already running pick up the new value on their next call.

Notion took this route to roll out the Notion CLI next to its MCP tools, which added file-upload capabilities to its agents. According to Notion, the approach met its security team's strict guidelines because sensitive API tokens are never handed to agents.